`launch-review` runs a full launch review within Product Legal, a plugin listed in the Claude marketplace. The launch is assessed against the user's framework and risk calibration, the latter learned by the plugin in its cold-start interview. Trigger phrases for the skill include "review this launch", "legal review for [feature]" and "can we ship this".